**A partner company runs the DNS for the Git server we use, and the name points to a private address.** I was about to add it to `git.private_hostnames` on our self-hosted Claude Managed Agents server. Correct?

Not in this case. `git.private_hostnames` is meant for a hostname that resolves to a private address and whose DNS records you control. Since the partner controls the records, refer to the server by its IP address instead, in two places. Put the IP address in `git.allowed_hostnames` in the settings file, and use it in the repository URLs that you supply when attaching repositories to sessions. If the host also uses a private certificate authority, trust that authority, and then apply the change.